**The Microsoft permission check in Claude's Microsoft 365 connector**

**Test permissions** runs a check, available on Team and Enterprise plans, in which Claude finds out which Microsoft permissions the tenant has approved for the Microsoft 365 connector. The tenant is the organization as it exists in Microsoft Entra. There are two times to run the check: once after setting up the connector, and again any time a tool fails with a permission error.